**Q: Our Go worker handles tool calls for a session with several threads, and every call seems to wait for the previous one. Is there a way to run them in parallel?**

A: Yes. Version 2.17.0 of the Anthropic Go SDK (anthropic-sdk-go, released 2026-12-01) added a `MaxConcurrentCalls` setting to both the session tool runner and the environment worker. The serial behavior you see is the default: calls still run one at a time unless you change the setting. Give `MaxConcurrentCalls` a value above 1 and the calls of different session threads run concurrently. A negative value also turns on concurrency and sets no limit. Note the scope, since the concurrency is between calls that belong to different session threads.